Dariela owns the Team plan workspace for a small freight brokerage. Her dispatchers use an add-on in Claude Desktop that looks up shipments, and she is about to restrict which add-ons staff may install. She worries that switching on the restriction will break the one tool they depend on.

These add-ons are desktop extensions, local MCP servers that members install in Claude Desktop, and the restriction is the desktop extension allowlist, available on Team and Enterprise plans. With the allowlist on, Claude Desktop compares each member's installed extensions with the list. An extension that is on the list and was installed from the directory keeps working while Claude Desktop can check it with claude.ai.

So Dariela adds the shipment extension to the list under **Organization settings > Connectors** before turning on the toggle, and confirms that her dispatchers installed it from the directory.